Omar keeps a claude.ai chat where he and Claude worked out naming rules for his app's analytics events. He is now coding in a local session in the Code tab of Claude Desktop and wants Claude Code to see those rules, but he still uses the chat and doesn't want it archived.

Adding the chat with `@` fits. He types `@` in the local session's prompt box and picks the chat. The original stays where it is. That is the difference from **Move to Claude Code**, which opens a new session and archives the chat when it succeeds.

The `@` option applies to local sessions and is rolling out gradually. Using it makes Claude Code save a copy of the chat on Omar's computer, and deleting the chat later leaves that copy in place.